A platform engineer watches his company's Claude Code telemetry. Some developers have begun using a quicker way of running Opus 4.6, and he wants to see that usage in his traces.

The quicker option is fast mode, which Claude Code 2.1.36 made available for Opus 4.6. Anthropic's documentation for it is at https://code.claude.com/docs/en/fast-mode.

Visibility in telemetry came in a later version. Claude Code 2.1.41 added a `speed` attribute to OTel events and trace spans, specifically for fast mode visibility. The engineer looks for `speed` on the events and spans his system collects. Because fast mode for Opus 4.6 arrived in 2.1.36 and the attribute in 2.1.41, versions between the two don't carry `speed`.